Cache pricing for Claude Mythos 5.1 (`claude-mythos-5-1`, for verified organizations only) separates writing to the prompt cache from reading from it. MTok stands for one million tokens.

| Operation | Price |
| :---- | :---- |
| 5-minute cache write | $12.50 / MTok |
| 1-hour cache write | $20 / MTok |
| Cache read | $0.25 / MTok |

The read price equals 2.5% of the model's $10 / MTok base input price. That percentage differs by model, so it should not be assumed for every Claude model.